Support tickets at a phone-accessory shop are triaged by Claude Haiku 4.5 (`claude-haiku-4-5-20251001`). The developer would like it to pause on ambiguous tickets and ask another model for a plan, and his first idea is a second copy of Haiku 4.5.

With the advisor tool (beta, Messages API type `advisor_20260301`), a working model called the executor consults an advisor model during generation. Claude Haiku 4.5 qualifies as an executor, but no executor lists it as an advisor, not even Haiku 4.5 itself, so that idea would return a `400 invalid_request_error`.

A Haiku-family advisor is still possible. Claude Haiku 5.5 advises some executors, Haiku 4.5 among them:

```python
tools = [
    {
        "type": "advisor_20260301",
        "name": "advisor",
        "model": "claude-haiku-5-5",
    }
]
```

The request's top-level `model` remains `claude-haiku-4-5-20251001`.